Credential isolation, in Anthropic's Zero Trust for AI Agents guide, ensures that each agent instance has unique credentials. The guide explains that with shared credentials a single theft gives attackers the combined access of every agent using that secret, and revoking it disrupts all of them. Credentials should never appear in code or configuration files. They should be injected at runtime from secrets management systems that log access and support emergency revocation.